# `create()` Versus `createStreaming()`: How Each Treats an Irregular Messages Request

Both Messages methods in the Anthropic Java SDK take a `MessageCreateParams`, and they mostly agree about requests that bend the rules. They differ in one case.

Two tools produce such requests. `JsonMissing.of()` forces a required parameter to be left out, and `JsonValue` replaces a typed value with raw JSON. Without `JsonMissing.of()`, an incomplete request never reaches either method: `build()` throws an `IllegalStateException` when a required body parameter or property is unset. The forced omission works for only some required parameters.

| Request | `create()` | `createStreaming()` |
|---|---|---|
| `model` omitted with `JsonMissing.of()` | Throws an exception | Throws an exception |
| `maxTokens` omitted with `JsonMissing.of()` | Throws an exception | Throws an exception |
| `messages` omitted with `JsonMissing.of()` | Gets an error from the Claude API | Throws an exception |
| `JsonValue` passed for `model`, `maxTokens`, or a non-null `thinking` value | `AnthropicInvalidDataException` | `AnthropicInvalidDataException` |

The third row is the point of divergence. It corresponds to this request:

```java
import com.anthropic.core.JsonMissing;
import com.anthropic.models.messages.MessageCreateParams;
import com.anthropic.models.messages.Model;

MessageCreateParams params = MessageCreateParams.builder()
    .maxTokens(1024L)
    .model(Model.CLAUDE_OPUS_5_6)
    .messages(JsonMissing.of())
    .build();
```

Here `build()` succeeds, since the omission is explicit. With `create()`, the error comes back from the API. With `createStreaming()`, the method itself throws because `messages` is absent.

The last row has a stated cause: the SDK reads `model`, `maxTokens`, and any non-null `thinking` value before it sends a Messages request, so a `JsonValue` override of those fields fails in both methods.